A museum's membership system relies on a third-party automation tool that accepts only an API key. The developer wants it to grant the admin role in the museum's Claude Console organization whenever a new technical lead is appointed.

An API key can manage admins through the Admin API only under an exception. Managing admins covers inviting one, giving a member the role, and changing or removing one. An admin enables the exception by turning on **Allow API keys to perform sensitive actions** on the Security page of the Claude Console.

Personal keys and service account keys carry a second condition: the account linked to the key must itself be an admin. A personal key belonging to a non-admin developer won't work even with the setting on. The exception also lets anyone who finds a leaked key perform these actions, so it should be turned off once nothing needs it.